**Q: Cancelling Claude Ultra. What happens to the included API credits?**

New ones stop, and the ones you already hold keep working until they expire. This applies to the monthly API credits included with Claude Max, Ultra, and Team plans, and it holds whether you cancel the plan or get a refund for it. Those credits expire at the end of each billing cycle, so any you want to use need to be spent before that point. Since they were included with the plan and not purchased, an unused amount can't be refunded either.